A theater's lighting assistant fires stage cues as soon as it spots a `tool_use` block in Claude's reply. The tools already carry `strict: true`, so the developer assumes that every block is safe to act on.

That assumption skips a condition. Strict tool use in the Claude API, which makes tool inputs follow a JSON Schema, gives its guarantees when the response's stop reason is `tool_use`. With that stop reason, the block's `input` strictly follows the tool's `input_schema`.

The lighting code should therefore read the stop reason first and fire cues only when it is `tool_use`. On models later than Claude 5.5, a response can in rare cases stop with `schema_enforcement_failed`. Such a response should be discarded and its calls left unrun. Claude 5.5 and earlier models have their own structured outputs guidance.